**Q: I've published artifacts from Claude Code and picked who sees them. Do the ones Claude posts in Slack work the same way?**

They follow different access models. An artifact that you publish from your own Claude Code session belongs to you. You control who can open it, and the sharing options depend on your plan and your organization's settings.

A Claude Tag artifact, published by a session in Slack, takes its access from the source channel. Anyone with access to that channel can open the page, which in a public channel is everyone in the workspace. Channel members with a Claude account in the organization can also share it further within the organization.